**Confirming that a Claude Desktop policy applies again on a device**

After changing the Claude Code managed settings that replaced a Claude Desktop policy, an administrator won't see a recovery record on the collector or in `main.log`. Verification takes two steps from the user: open a fresh session for every session type listed in the `main.log` warning, then create a diagnostic report. Success means that the warning about missing limits has disappeared from one file inside that report, `managed-config.txt`.